**Q: My machine can't reach Anthropic. Is there a way around the check that WebFetch does in Claude Code?**

Yes. The `skipWebFetchPreflight` setting skips the WebFetch hostname check, and it is meant for exactly your case, when Anthropic is unreachable.

The key has no special scope restriction, so any of the four Claude Code settings files will take it: user settings in `~/.claude/settings.json`, project settings in `.claude/settings.json`, local settings in `.claude/settings.local.json`, or the managed settings your organization deploys. It is grouped with Claude Code's privacy and telemetry settings.